"Our key is on, so everything about this connection is under it, right?" The question came from a developer at a publishing house whose editors look up manuscript deadlines on an internal server through Claude.

The answer is no. The connection is a Claude Enterprise MCP tunnel, and with customer-managed encryption keys the encryption is split. Anthropic's key encrypts three kinds of tunnel data:

- the names of your tokens
- certificate fingerprints
- connector URLs, the addresses used to add a connector by URL

Your own key handles the tunnel names and certificate authority (CA) certificates that you add while it is active. The deadline lookups are a separate case: MCP requests and responses follow the key coverage of the Claude product that sends them, so the developer has to check the product that the editors use.